# Design note: where SEP-1319 lands for a team that generates code from the MCP specification

## Context

Our build includes a generator that parses the Model Context Protocol (MCP) specification and produces code and reference documentation from it. SEP-1319, an MCP proposal created 2025-08-08 with the status Final, moves the payloads of RPC (remote procedure call) requests into standalone, named schemas. This note records which parts of our work it reaches.

## What kind of change it is

SEP-1319 is an edit to the structure of the specification document. Protocol behavior is outside its scope. After the refactoring, a method definition points to its payload by name:

```ts
export interface CallToolRequest extends Request {
  method: "tools/call";
  params: CallToolRequestParams;
}
```

Previously the fields `name` and `arguments` were written inline under `params`. They now belong to the top-level `CallToolRequestParams` interface.

## Who feels it

Because the document is what changes, the effect falls on whoever consumes the document.

- **The generator.** Tools that parse the specification to emit code or documentation are one of the two groups chiefly affected. This holds although the JSON exchanged between clients and servers stays the same, since the generator's input is the specification text and not the traffic. A parser that looks for fields nested inside the method definition finds a reference there instead.
- **Our engineers.** Developers who read the specification are the other chiefly affected group. They find the data model (the "what") defined apart from the RPC method (the "how").
- **Our existing compliant client and server.** The main impact does not fall on them, and SEP-1319 requires no changes from them.

## Decision

We will review the generator's handling of referenced `params` and `result` schemas and brief the engineers on the new layout. Since SEP-1319 does not reflect protocol changes made after its finalization, the review uses the current MCP specification and its changelog as the authority.